**Users of my support bot, built on Claude Managed Agents, stare at a spinner for the whole of a long answer. Is my SSE client buffering something?**

Probably not. This is how the Managed Agents (beta) event stream behaves by default. The agent's text is sent as a buffered `agent.message` event, and that event is emitted only after the model request that produced it finishes. Until then your client has no text to display.

The feature you want is live previews. They let you render assistant text incrementally while the model is still generating, and you request them per stream connection through the `event_deltas[]` query parameter. The buffered `agent.message` still arrives afterwards and remains the authoritative version of the reply.